**I'm writing my first client for our self-hosted Claude Managed Agents server, which runs 0.20.0. Can I send any number of events in one call, or do I have to chunk them?**

Chunk them whenever you have more than 50. Version 0.20.0 set a maximum of 50 events per request, and a larger batch comes back as a `400` error. With 120 events to deliver, for example, you would send three requests of 50, 50 and 20.

If you borrow code from a client written against 0.18.0, check its batching, because oversized batches that worked on that release fail on 0.20.0. Build the split into the function that sends events so that no caller can exceed 50.